An organization might run an old reporting tool on Java 8 and a new web service on JDK 25, and want both to talk to Claude. One library covers the pair, with no need for two styles of request code, because the Anthropic Java SDK requires only Java 8 or later. Creating a client with `AnthropicOkHttpClient.fromEnv()`, building `MessageCreateParams` and sending them to the Claude API look the same in each codebase. A JDK older than Java 8 falls outside the SDK's stated requirement.